A birdwatching identification helper starts with broad access to the web. Once the user says which country the photo came from, the developer wants lookups limited to a few regional field-guide sites for the remainder of that chat.

Claude Managed Agents supports this through per-tool web settings: `allowed_domains` and `blocked_domains` control which domains web search and web fetch may reach. To change them partway through a session, wait until the session is `idle` (or interrupt it), then call `sessions.update()` with an `agent.tools` array containing the new lists.

That array is a full replacement. It must hold every tool, the toolset's `default_config` and `configs`, and each custom tool's `permission_policy`; otherwise the policy reverts to `always_allow` and disabled web tools come back on. The updated lists apply to the rest of that session and do not propagate to the agent object.